**My older code deletes skill versions using a long timestamp like "1759178010641129". I assumed the version is always that timestamp. Is it?**

Only under one condition. In the beta Claude API's Delete Skill Version endpoint, `DELETE /v1/skills/{skill_id}/versions/{version}`, the `version` path parameter identifies the skill version by its version ID. The exception is a request that carries the `skills-2025-10-02` beta header: such a request addresses versions by their Unix epoch timestamp instead, and "1759178010641129" is an example of that form.

So the right value depends on your headers. If your code still sends `skills-2025-10-02`, the timestamp is what belongs in the path. If the request goes out without that beta header, supply the version ID.